**How to sort a run's results among the three ASM aggregate documents**

The instrument-data-to-allotrope skill in Anthropic's bio-research plugin has a reference file, the Field Classification Guide, for placing raw instrument output into the Allotrope Simple Model (ASM) structure. In its hierarchy, each `<technique>-document` holds one run's or sequence's data: the `analyst` who performed the analysis, plus a `measurement-aggregate-document`, a `processed-data-aggregate-document` and a `calculated-data-aggregate-document`.

1. Record who performed the analysis in `analyst`.

2. Pick out the direct instrument readings, meaning values not computed from other values in this analysis. These "ground truth" data go in a `measurement-document` inside the measurement aggregate. A count of 2.5e6 cells maps to `total-cell-count`, 1234.5 mAU·min to `peak-area`, and a measured concentration of 1.5 mg/mL to `mass-concentration`.

3. Place the output of an algorithm or processing method, such as a `peak-list`, in the `processed-data-aggregate-document`. It contains `processed-data-document[]` entries, and each entry holds the processed results together with a `data-processing-document` for the processing parameters.

4. Place values computed from other measurements in the `calculated-data-aggregate-document`, which contains `calculated-data-document[]` entries. The guide asks for a `calculation-description` when possible and shows this structure:

```json
{
  "calculated-data-name": "viability",
  "calculated-result": {"value": 95.2, "unit": "%"},
  "calculation-description": "viable cells / total cells * 100"
}
```

Concentration can fall under either step 2 or step 4. A measured concentration is a raw reading stored as `mass-concentration`, while a concentration derived from a standard curve, such as 125 ng/µL, is stored as a `calculated-result`.